**Admin-provisioned skills on Claude Team and Enterprise**

Admin-provisioned skills are skills (repeatable workflows taught to Claude) that an admin on a Claude Team or Enterprise plan deploys centrally, for the whole organization, from Admin Settings. Anthropic announced this capability on December 18, 2025. Once provisioned, a skill is enabled by default for every user. The default is not binding: each user can still toggle an individual skill off.